`claude-mythos-5-1` is the model ID that selects Claude Mythos 5.1, a model limited to verified organizations. The same string works on four platforms: the Claude API, Microsoft Foundry, Claude Models on Google Cloud (Google managed), and Claude Models on Google Cloud (Anthropic managed). Amazon Bedrock is the exception among the supported platforms, because its IDs for this model carry a prefix.